Having fetched a credential that links her bot to a meeting attendee, a front-end developer is unsure where it goes in the browser join call, and whether to leave the older user credential in place as a fallback.

The bot-authentication reference in the partner-built Zoom plugin for Claude shows the Zoom Meeting Web SDK call. The OBF (On-Behalf-Of) token goes in `obfToken`, next to the JWT `signature`, which is always required:

```javascript
ZoomMtg.join({
  signature: signature,      // JWT signature (always required)
  sdkKey: clientId,
  meetingNumber: meetingNumber,
  passWord: password,
  userName: "Meeting Bot",
  obfToken: obfToken,        // OBF token (NOT zak)
  success: (success) => console.log('Joined'),
  error: (error) => console.error(error)
});
```

The fallback idea does not work. The `zak` field, which carries a ZAK (Zoom Access Key) token, and the `obfToken` field are mutually exclusive, so only one may be used. She removes `zak` from the call.